**`/phone/inbound_blocked/rules` (Zoom Phone API)**

`/phone/inbound_blocked/rules` is the Zoom Phone API path for an account's inbound block rules. According to the Phone reference in the partner-built Zoom plugin for Claude, GET, POST and DELETE on this path list, add and delete account-level rules. Updating a rule is the one operation of the four that puts an ID, `blockedRuleId`, in the path.

```
GET    /phone/inbound_blocked/rules                  ListAccountLevelInboundBlockRules
POST   /phone/inbound_blocked/rules                  AddAccountLevelInboundBlockRules
DELETE /phone/inbound_blocked/rules                  DeleteAccountLevelInboundBlockRules
PATCH  /phone/inbound_blocked/rules/{blockedRuleId}  UpdateAccountLevelInboundBlockRule
```